Adding "think less" to a system prompt may leave the amount of thinking from Claude Sonnet 5.5 much as it was, because such instructions don't reliably work on this model. Dropping to a lower effort level does reduce thinking. Developers running agents should weigh what comes with it: long tasks at `medium` or `low` are more prone to the model pausing for user input before it finishes, and `low` specifically can result in a change going unverified.